**Q: An old tutorial I'm following sets a thinking token budget by hand. Should I copy that pattern for Claude Mythos 5?**

That tutorial is describing extended thinking, the manual mode in which you supply `budget_tokens`. It belongs to earlier Claude models and is not how Claude Mythos 5 thinks.

The thinking mode of Claude Mythos 5 is adaptive (always on). The model chooses how much to think instead of working to a number you pick, and you steer that choice with the effort parameter. On the Claude API, effort defaults to `high` for Claude Mythos 5. When adapting the tutorial, leave the manual budget behind and treat effort as the setting to adjust.